# What a self-hosted Claude Managed Agents server assumes when gateway settings are left blank

Setting `inference.provider: gateway` tells a self-hosted Claude Managed Agents server to send model calls to a model gateway that you operate. The gateway settings take effect only under that provider. Some of them fall back to a default, and others must be supplied.

**No fallback exists for these four.** Each is required:

- `inference.gateway.url`
- `inference.gateway.format`
- `inference.gateway.model_map`
- `inference.credentials.supplier`

**These fall back to a value, and two of the values depend on another setting.**

| Left unset | What the server does |
| --- | --- |
| `inference.gateway.streaming` | Streams with the `anthropic-messages` format. Does not stream with `bedrock-invoke` or `vertex-raw-predict`. |
| `inference.credentials.send_as.header` | Carries the credential in `Authorization`. |
| `inference.credentials.send_as.scheme` | Writes `Bearer` before the credential under `Authorization`, and writes no such word under a different header. |
| `inference.credentials.exchange.expiry` | Uses `expires_in`. |

Streaming here means that the server makes the format's streamed call, so a reply reaches it piece by piece as the model generates it. An operator who changes the format from `anthropic-messages` to `bedrock-invoke` and touches nothing else has also turned streaming off. Changing the header name has a similar side effect: the `Bearer` prefix disappears unless the scheme is set explicitly.

The last row matters only with `inference.credentials.supplier: oauth_exchange`, the supplier for short-lived tokens. The name of its default understates what it does. With `expires_in`, the server compares the `expires_in` field of the token endpoint's response with the `exp` claim inside the token and takes the earlier one as the end of the token's life. The alternative value, `jwt_exp`, relies on the `exp` claim and nothing else.